Kwame is reviewing credentials at a retail group that has enrolled in Claude's centralized management, where a parent organization sits above the group's Claude organizations. A colleague has asked for a key created at the top level, and Kwame wants to know how far such a key reaches before anyone hands it out.

A Compliance API key created at the parent organization can read data in every organization under that parent. Its reach is not limited to one regional or brand organization. If the key also has the delete scope, meaning the permission to delete, it can delete that data as well. Kwame therefore has two things to weigh: a parent-level key reads across all organizations beneath it, and adding the delete scope extends that reach to deletion.